A neuroscience postdoc has just finished training her model on developing brain cells. The trained object is sitting in memory, and she needs its results saved back into her dataset so that she can plot them. The veloVI reference in the scvi-tools skill of Anthropic's bio-research plugin (knowledge-work-plugins repository) extracts three outputs from a trained veloVI model, named `vae`, each with 25 samples.

```python
latent_time = vae.get_latent_time(n_samples=25)
adata.obs["veloVI_latent_time"] = latent_time

velocities = vae.get_velocity(n_samples=25)
adata.layers["veloVI_velocity"] = velocities

adata.layers["veloVI_expression"] = vae.get_expression_fit(n_samples=25)
```

Latent time, which is pseudotime from velocity, goes into `adata.obs` under `veloVI_latent_time`. The velocity estimates go into the layer `veloVI_velocity`, and the expression states from `get_expression_fit` go into the layer `veloVI_expression`. Later plotting steps in the reference refer to `veloVI_latent_time` and `veloVI_velocity` by name.